**`/usage-credits` in Claude Code**

`/usage-credits` helps a subscriber turn on usage credits, which Claude Code fast mode requires.

```
/usage-credits
```

For Pro, Max, and Ultra, the command opens **Settings > Usage** on claude.ai, whose **Usage credits** section holds the control. For a Team or Enterprise member lacking billing access, the command sends a request to the organization's admins. A member who does have billing access enables credits for the whole organization at **Organization settings > Usage**.